**A missed `/loop` wakeup after a background session restart**

Timing decides whether a pending `/loop` wakeup survives a restart in Claude Code. If a background session comes back after its next wakeup was already due, the overdue wakeup does not fire. Claude Code tells you about the missed wakeup, and about the size of the delay, with this notice:

```text
This session restarted <time> after its next /loop wakeup was due, so that wakeup will not fire
```